Consultants at Femi's firm should reach Microsoft Foundry from Claude Code with their Entra ID accounts, but laptops configured earlier never show that sign-in.

Femi left **Azure AI Foundry base URL** empty in the Enterprise Admin Console. In that case, Claude Code doesn't use or offer in-app Entra ID sign-in on a computer whose managed settings set any of these variables:

```
ANTHROPIC_FOUNDRY_API_KEY
ANTHROPIC_FOUNDRY_AUTH_TOKEN
AZURE_CLIENT_SECRET
AZURE_CLIENT_CERTIFICATE_PATH
AZURE_FEDERATED_TOKEN_FILE
AZURE_PASSWORD
AZURE_CONFIG_DIR
AZD_CONFIG_DIR
IDENTITY_ENDPOINT
MSI_ENDPOINT
AZURE_POD_IDENTITY_AUTHORITY_HOST
AZURE_CLIENT_ID
AZURE_AUTHORITY_HOST
AZURE_TOKEN_CREDENTIALS
```

He checks the laptops' managed settings against that list. Filling in a base URL would change the picture only partly. `AZURE_CLIENT_ID`, `AZURE_AUTHORITY_HOST`, and `AZURE_TOKEN_CREDENTIALS` would stop blocking the Entra ID sign-in, while the remaining variables would count as cloud credentials that keep Claude Code from using the console connection.